Once its veloVI model is trained, `run_velocity_analysis` (from the veloVI reference of the scvi-tools skill in Anthropic's bio-research plugin) writes two results into the AnnData. Latent time, the pseudotime derived from velocity, goes into `adata.obs["latent_time"]`, and RNA velocity goes into `adata.layers["velocity"]`, each computed with `n_samples=25`. The function then builds the velocity graph for visualization. It computes neighbors and a UMAP only when `X_umap` is absent from `adata.obsm`.

```python
adata.obs["latent_time"] = model.get_latent_time(n_samples=25)
adata.layers["velocity"] = model.get_velocity(n_samples=25)

scv.tl.velocity_graph(adata, vkey="velocity")

if "X_umap" not in adata.obsm:
    sc.pp.neighbors(adata)
    sc.tl.umap(adata)
```